**Q: I've been approving read and write connector requests in Claude Enterprise the same way. Is that fine?**

Write deserves a different level of sign-off. Read access only lets Claude see a connected system, for example by fetching a doc or searching a tracker. Write access lets Claude, acting as the member, change or overwrite information in that application, so it carries more risk. Consider having your organization's named data-risk owner approve each write grant. That way the person who owns the risk is the one managing it. If a team asks for Claude to file tickets or edit wiki pages, that request is the kind to send to the data-risk owner before it's granted.